**`thread_already_continued` points at a spent response id**

`thread_already_continued` is a 400 from message threads, the Claude Messages API beta (header `message-threads-2026-08-12`) that stores a conversation server-side. Each response `id` can be continued once, so the fix is to name the latest one:

```json
"thread": {"type": "continue", "previous_message_id": "<latest response id>"}
```

The latest response may never have reached the client. In that case there is no `id` to switch to, and the client replays: it sends the full conversation in a new create request.